A team building a support-ticket dashboard wants Claude's response body as plain JSON for an archive. Their code calls `.with_raw_response` in the `anthropic` Python SDK to get the HTTP response object, then reaches one level deeper with `r.http_response.json()`. While moving from 0.x to 1.x, they wonder whether all those lines need editing.

They do not: `r.http_response` keeps working in 1.x, so the existing lines can stay. In 0.x that detour was the only route. The 1.x classes, `APIResponse` for sync clients and `AsyncAPIResponse` for async ones, also offer `json()` and the iterators `iter_bytes()`, `iter_text()` and `iter_lines()` directly, which new code can use.

```python
# 1.x sync
data = r.json()

# 1.x async
data = await r.json()
async for chunk in r.iter_bytes():
    ...
```